**Q: I've already built a few Claude integrations on Bedrock, and now I want Claude calling my own functions. How deep does the Claude Academy Bedrock course go on that?**

The "Tool use" module of Claude Academy's "Claude with Amazon Bedrock" course has twelve lessons on it, plus a quiz. After "Introducing tool use", it covers tool functions, JSON Schema for tools, handling tool use responses, running tool functions and sending tool results.

The later lessons extend those basics. They cover multi-turn conversations with tools, adding multiple tools, batch tool use, structured data with tools, flexible tool extraction and the text editor tool. The quiz on tool use closes the module.